HTTP and WebSockets are both supported ways to connect a Model Context Protocol (MCP) client to an MCP server, and various other network protocols can be used as well. They are alternatives to standard input/output, which the most common setup uses when client and server share a machine. An MCP client inside an application's server can, for instance, talk both ways with a GitHub MCP server over WebSockets.